A logic puzzle site stores Claude's reasoning block for each solved puzzle. Its accumulator reads a `thinking` key from every delta in the block and crashes on the last one, which has no such key.

When a Claude Messages API response with thinking is streamed, a thinking block is built from two kinds of delta inside `content_block_delta` events:

```json
{"type": "thinking_delta", "thinking": "..."}
{"type": "signature_delta", "signature": "..."}
```

The first kind carries the text of the block's `thinking` field. The second arrives just before `content_block_stop` and holds the signature, which the API uses to verify the block's integrity. The accumulator should branch on the delta's `type`, appending text in one case and storing the signature separately in the other. How much text the thinking deltas carry depends on the thinking display setting, and some deltas can hold an empty string.